`type` is a read-only String attribute of the `anthropic_beta_claude_tag_bundle_target` data source in the Anthropic Terraform provider. It has two available values, "slack_channel" and "slack_workspace". These match the two kinds of target the data source covers, since it represents one Bundle attached to one Slack channel or one Slack workspace. The documentation adds that more types of target can be added.

```hcl
data.anthropic_beta_claude_tag_bundle_target.example.type # "slack_channel" or "slack_workspace"
```